`content-studio` is a skill that serves as the entry point for the TechWolf content-studio plugin, which is listed as Content Studio on the Claude plugin marketplace. The listing gives three uses for it: understanding the workflow, picking the right content skill, and starting setup for a new author or repository. It is one of eight skills in the plugin.